Lena, a QA lead, wants to adjust settings for a couple of browser actions in her Claude Messages API integration, and she is unsure what label to file each adjustment under. Does the waiting action go under a type name, a number, or something else?

The object she needs is `BrowserToolsetConfigs`, the per-member configuration for `browser_toolset_20260801`. A member is one tool within that toolset, such as `wait`, `type` or `triple_click`. The object has one optional field per member tool, and each field is keyed by the member name.

That key is the same name the member's `tool_use` blocks carry. If Lena's logs show a block with `name: "wait"` and `toolset_name: "browser"`, then `wait` is the key under which that tool's configuration goes. Since every field is optional, she fills in only the members she wants to change.